A publishing group runs several imprints, each with its own Claude organization under one parent. A developer at one imprint maintains a reporting tool whose key has the `read:org_audit` scope. She wants the weekly report to show the cases Anthropic has sent for review, ideally for every imprint.

Her key may cover part of that. On Claude Platform, where the Safety Cases API (beta, part of the Compliance API) is available, keys with `read:org_audit` can read Safety Cases and Safety Notices. Two limits apply. They read only their own organization's cases and notices, and they can do so only if that organization has a parent organization.

Her imprint has a parent, so her report can include its own Safety Cases if the API is available there. The other imprints' cases are out of that key's reach.